Attribute meanings and names shift between releases of the Open Cybersecurity Schema Framework (OCSF). `actor.application` is the preferred replacement for the deprecated `actor.app_name` in version 1.9.0. In version 1.7.0, the originating system's identifier belongs in `metadata.original_event_uid`, because `metadata.uid` there names the OCSF event. When you convert Security posture activities from the Anthropic Compliance API and validate them against any other release, recheck each attribute, since the mapping was written for OCSF 1.6.0.